A film-production company on Claude Enterprise wants a searchable library of the script ideas that its writers developed in Claude conversations, together with uploaded files and project folders. The developer must decide which credential to request before writing any code.

Content of this kind comes from the Compliance API, and the fitting credential is a Compliance Access Key. It gives full Compliance API access: the Activity Feed (the record of who did what and when) plus chats, files, projects, sessions, users, organization metadata, and organization settings. A Console Admin API key offers Activity Feed access but cannot carry the scopes that content and directory endpoints require.

One condition decides whether the plan is feasible. A standalone Claude Console organization, meaning one with no parent organization, cannot create a Compliance Access Key, so the content endpoints are unavailable to it.